**Cleaning up our Claude Enterprise plugin list: can the API delete plugins left behind by people who quit? And why did deleting one from our Git-backed marketplace return 400?**

What matters is the kind of marketplace holding the plugin. In the Plugins API, `DELETE /v1/organizations/plugins/{plugin_id}` works on any plugin in a `manual` marketplace. That covers a member's own plugin, even when the member is no longer in the organization.

A marketplace synchronized from Git is different: deleting one of its plugins through the API returns the `400` you saw. Take the plugin out of the repository, or remove the whole marketplace in claude.ai.

Deleting requires an Enterprise Admin API key with the `write:plugins` scope, and it cannot be undone.